`HeaderMismatch` is the JSON-RPC error that a Model Context Protocol (MCP) server on Streamable HTTP, revision 2026-07-28, MUST return with `400 Bad Request` when a request's `MCP-Protocol-Version` header differs from the version in its body. The body value is the `io.modelcontextprotocol/protocolVersion` field inside `_meta`, and the two MUST match. A request with the header `MCP-Protocol-Version: 2026-07-28` therefore needs this field in its params:

```json
"_meta": {
  "io.modelcontextprotocol/protocolVersion": "2026-07-28"
}
```